`claude_chat_id` is an optional field on the Claude Compliance API's `claude_file_uploaded` activity. It holds the chat ID only when the chat was known at upload time, and it is null for the upload-then-attach flow, in which a file is uploaded first and attached to a chat afterward. To find the chats that a file was later attached to, use this endpoint with the activity's `claude_file_id`:

```
GET /v1/compliance/apps/chats/files/{claude_file_id}
```